**When to contact the account team before setting up EFS on Google Cloud**

Setup can be blocked by controls a company already runs in Google Cloud, so a conversation with the Anthropic account team sometimes comes before any other step. For a platform preparing to serve Claude to its own customers with Enterprise Frontier Safeguards (EFS, in beta) on Claude Models on Google Cloud (Google managed), two controls call for that conversation: domain-restricted sharing and VPC Service Controls. Using just one is enough. Additional help is available from the Google Cloud account team.